A platform engineer added rules to limit which tools Claude Code may use, and a coworker mentioned seeing a warning about them at launch. The engineer wants to find it in his own interactive session.

Claude Code puts startup warnings in two places, and he should check them in order. First come the rows below the startup banner, where some warnings about permission rules appear, such as `⚠ Deny rule Bsh matches no tool · check for typos`. Second is the debug log, which Claude Code keeps only in debug mode. To read the warnings in it, he starts Claude Code from his shell this way, then opens the file at that path:

```bash
claude --debug-file <path>
```

Before v2.1.305, he should look on stderr as well, including for the permission-rule warnings that now show below the banner.